A C# developer at a dental-supplies wholesaler is handed a colleague's Python snippet that manages Claude project areas and asked to rebuild it in the .NET back office. Typing `client.organization.workspaces` in her editor matches nothing.

Workspace management belongs to the Admin API on Claude Platform, and the SDK exposes it under one namespace whose spelling follows each language:

| SDK language | Namespace |
|---|---|
| Python | `client.organization.workspaces` |
| C#, Go | `client.Organization.Workspaces` |
| Java, Rust | `client.organization().workspaces()` |
| PHP | `$client->organization->workspaces` |

For C# she writes `client.Organization.Workspaces`, with capital letters, the same form that Go uses. Java and Rust reach the namespace through method calls, and PHP through arrows. In every language the calls need Admin API credentials, such as a Console Admin API key or an access token with the `org:admin` scope. A key scoped to a single workspace doesn't work.